Several Python libraries can process PDFs, and an Agent Skill on Claude Platform that names them all (pypdf, pdfplumber, PyMuPDF, pdf2image and so on) gives Claude confusing instructions. Unless several approaches are necessary, the author should pick one. For text extraction the pick is pdfplumber:

```python
import pdfplumber
```

One exception is then added: scanned PDFs that need OCR go through pdf2image plus pytesseract. This arrangement is called providing a default with an escape hatch.